**Getting citations to your documents without a tool call**

A developer who already has the relevant passages in hand does not need a custom tool to pass them to Claude as citable material. The Claude Messages API offers two delivery routes: inside a tool result, or straight in the user message. On the second route, each passage becomes a content block of type `search_result`, placed at the top level of the user turn. With `citations.enabled` set to `true`, a supported model like `claude-sonnet-5-6` attributes its answer to those passages. This route is unavailable in Managed Agents, where only tool results can carry `search_result` blocks.